**Lesson: what goes into Claude Mythos 5.1 and what comes out**

*Kinds of content.* A request to Claude Mythos 5.1, which is available to verified organizations only, can contain text and images. The reply is text. A scanned chart is valid input, but an answer about it arrives in words. What the model learned in training runs to June 2026, which is both its training data cutoff and its reliable knowledge cutoff.

*Room in the window.* The context window holds 1M tokens. On the current tokenizer, which arrived with Claude Opus 4.7, that equals about 555k words or 2.5M Unicode characters. Older rules of thumb overstate the capacity: models before Claude Opus 4.7 fit roughly 750k words into 1M tokens. A 600k-word archive would have fit by the older ratio and does not fit by the current one. For the smaller figure of 200k tokens, the listed estimate is roughly 150k words.

*Length of a reply.* On the synchronous Messages API, Claude Mythos 5.1 produces at most 128K output tokens. Some models can reach 300k output tokens on the Message Batches API with the `output-300k-2026-03-24` beta header: Claude Opus 5.5, Opus 5, Opus 4.8, Opus 4.7, Opus 4.6, Sonnet 5.5, Sonnet 5, Sonnet 4.6 and Haiku 5.5. Claude Mythos 5.1 is absent from that list.

*How the sizes compare.* Claude Fable 5.2, Claude Opus 5.6, Claude Sonnet 5.6 and Claude Haiku 5.5 match Claude Mythos 5.1 with a 1M context window and a 128K max output, so these two numbers do not separate the five models. All five use adaptive thinking, in which the model chooses how much to think. It is marked always on for four of them, with Claude Haiku 5.5 the exception.